Code that detects fallback turns only by searching for a `fallback` block will miss some of them. With the Claude API's server-side fallback beta, where refusals are retried on a different model, a turn can go directly to the fallback model without any model declining first. That response has no `fallback` block, and its `fallback_message` entry is what marks it. The mechanism that routes the turn this way is sticky routing.